Receiving a review from Claude's managed Code Review service doesn't, by itself, mean a GitHub pull request has been approved or blocked. For the outcome of a review to influence who must approve, the repository needs a policy file that can take that outcome into account. Such a file can alter which pull requests are reviewed automatically as well. It is the Claude Approvals policy file, and these effects apply only to repositories that have one.